Dana runs a two-chair barbershop. In late July 2025 she realizes she never sent the tax payment that was due in June, and she wonders whether she can just spread that money over the payments still ahead and forget about it.

The tax-season-organizer skill in Anthropic's small-business plugin, published in the GitHub repository anthropics/knowledge-work-plugins, tells Claude not to do that quietly. When today's date is past a quarterly estimated tax due date and nothing has been paid against it, Claude is to say so out loud instead of folding the missed quarter silently into the remaining ones. The reason is timing: a late payment accrues interest and penalty from its own due date, not from the next one. For Dana, that is the 2025 second-quarter date of June 16, 2025, not September 15.